A podcast-notes generator on a bare-metal host can't authenticate to the Claude API, and its developer wants to see what is inside the token file without writing a program. The file is kept current by spiffe-helper and holds a JWT-SVID, the short-lived identity token from Idira Secure Workload Access (SWA) that Workload Identity Federation exchanges for an Anthropic access token.

`jq` can decode it locally. Run this as the workload's user, with `ANTHROPIC_IDENTITY_TOKEN_FILE` set to the file's path:

```bash
jq -rR 'split(".")[1] | gsub("-";"+") | gsub("_";"/") | @base64d | fromjson
 | {iss, sub, aud, lifetime: (.exp - .iat)}' "$ANTHROPIC_IDENTITY_TOKEN_FILE"
```

The command takes the token's second dot-separated part, converts and decodes its base64url text, and prints the issuer, the SPIFFE ID in `sub`, the audience and the lifetime in seconds.